**My message thread suddenly returns a 404 with `thread_not_found`. Can I fetch it back somehow?**

No. Message Threads (beta) on the Claude Messages API has no endpoint for listing or reading a thread, so you recover from your own copy of the conversation. Replay it: send the full `messages`, `system` and `tools` in a new create request, meaning one with `"thread": {"type": "create"}` and the `message-threads-2026-08-12` beta header. After that, continue from the new response's `id`.

A thread is best-effort storage that expires 5 minutes after its last request, and the 404 doesn't tell you which cause applied. Expiry, an unstored previous turn, or a different API identity all produce the same `error.details.error_code`, and a replay is the remedy for each.